A developer who has several independent tasks, such as a bug fix, a pull request review and a flaky-test investigation, can dispatch each to its own Claude Code session and watch them as rows on a single screen. That screen is agent view, which `claude agents` opens. The version of Claude Code that first shipped it was v2.1.139, where it arrived as a research preview. It still carries that status, so shortcuts and layout can differ between releases.